**Questions before enrolling in AI Fluency for Scientists (beta)**

*What is it?* It is a Claude Academy course, labeled beta, built as a structured program that teaches scientists to approach their work in an AI-fluent way.

*I run a bench lab and have never used AI. Is it for me?* Yes. The course is meant for working life scientists in bench, computational or clinical roles, and it assumes no AI experience.

*How much time does it take?* About 3 hours across 40 lessons. A single lesson takes between 2 and 7 minutes.

*Will I get a badge?* No, this course has no completion badge.

*How is it organized?* There are six sections, in this order:

1. Lay the groundwork
2. Give AI the context and goals it needs
3. Build good habits for working with AI
4. Learn to work agentically
5. Find the edge of Claude's evolving capabilities
6. Set benchmarks for the progress that matters to you

*What does a lesson look like?* Most are hands-on exercises in Claude. In "Learn what a benchmark is," for example, you read about benchmarks (standard tests for AI models), go to your course chat, and ask Claude which one is closest to your work:

```text
Which public AI benchmark is closest to my work? Give me the link. Tell me what it tests, describe one task without copying it, and list the parts of my work that it does not test.
```